**Remote Control and `ANTHROPIC_BASE_URL`**

Remote Control in Claude Code is disabled when `ANTHROPIC_BASE_URL` points at a non-Anthropic host. This rule was introduced in version 2.1.196. It matches behavior that already existed under these three variables:

```
CLAUDE_CODE_USE_BEDROCK
CLAUDE_CODE_USE_VERTEX
CLAUDE_CODE_USE_FOUNDRY
```

A custom base URL on a non-Anthropic host therefore has the same effect on Remote Control as those settings.